Needing another ID token after the initial login is something to plan for at the very start of the flow. The decision shows up when your app first redirects the user to Claude's authorization endpoint, which is Step 1 of Sign in with Claude (Claude Platform, beta). At that point, an app with this need asks for a refresh token.